The decoded token on a developer's screen doesn't resemble the example she expected. She is connecting a coworking space's room-booking assistant on Azure to the Claude API, using an app registration that a predecessor left behind, and the payload's `ver` claim is `1.0`.

Anthropic's setup for Workload Identity Federation with Microsoft Entra ID assumes v2.0 tokens. A v1.0 token, which a reused registration may emit, has different claim names and values, so she should address the version before going further. The federation rule, Anthropic's check on incoming tokens, matches those claims.

The audience app registration produces v2.0 tokens when `requestedAccessTokenVersion` is `2`. With `APP_ID` holding the registration's app ID, the standard setup applies it this way:

```bash
az ad app update --id "$APP_ID" \
  --identifier-uris "api://$APP_ID" \
  --set api.requestedAccessTokenVersion=2
```

A v2.0 token shows `"ver": "2.0"` when decoded.